**Asked by a startup founder:** My cofounder says anything below 1080p makes computer use on Claude Sonnet 5 useless, so there's no saving to be had on image size. True?

**Answer:** No. For particularly cost-sensitive workloads, 720p and 1366×768 are both lower-cost options, and Claude Sonnet 5 still delivers strong computer use performance at those sizes. Your cofounder may be thinking of Anthropic's internal testing, which found 1080p to be a good balance of performance and cost. That result describes a balance point, not a minimum. If cost matters most for your product, run your actual tasks at 720p or 1366×768, compare the results with 1080p, and let your own testing decide which setting you ship.